**Q: We're adding Claude Managed Agents to our capacity spreadsheet. Which `group_type` filter on `/v1/organizations/rate_limits` returns the agent limits?**

None of them does. That Rate Limits API endpoint returns organization-level limits for the Messages API and its supporting resources only. Limits for other products, Claude Managed Agents among them, are not included, so no filter will surface them.

What the endpoint does return is a list of rate limit groups. Model groups cover model versions that share one set of limits, and the remaining groups cover the Message Batches API and the web search tool. The `group_type` query parameter restricts the list to one of those group types, which is handy if your spreadsheet has a tab just for `model_group` entries.